`client.beta.deployments.pause`, in the Python and TypeScript SDKs for Claude Managed Agents (beta), performs PauseDeployment on a scheduled deployment, the resource that creates agent sessions on a cron schedule. Its effect is limited to scheduled triggers, which are suppressed. Manual triggers remain allowed, so this RunDeployment request still works while the deployment is paused:

```
POST /v1/deployments/{deployment_id}/run
anthropic-beta: managed-agents-2026-04-01
```

A pause therefore does not block every run of the deployment.